**What "cheaper" has to mean before a Claude cost plan is signed**

*Purpose.* This explainer covers the cost wording in the plan for an eval-driven search that lowers a Claude app's cost while holding quality.

*The word is ambiguous by default.* The reported cost of one eval run can diverge severalfold depending on its pricing basis. Caching is one cause. Cached input on the Claude API bills below the fresh-input price, so a cache-adjusted accounting and a flat accounting of the same run pull apart fast when the cache rate is high.

*Three choices remove the ambiguity.* The plan locks and states, up front:

- the price sheet in use;
- cache-adjusted or flat accounting;
- promotional or standard pricing.

*The locked basis pays off before any run.* With the rate card in hand, paper arithmetic can exclude whole configurations at a cost of zero eval runs, so it comes ahead of any spending.

*The basis then feeds the adoption gates.* A candidate change, such as a prompt edit, an effort cut or a model swap, is adopted only if all three gates pass. Held-out quality must stay within a band of the incumbent configuration, named before running. Cost must be strictly lower beyond a registered margin, measured at the stated basis. The predicted mechanism must appear in the measurements; an edit said to remove duplicate lookups, for instance, has to show fewer tool calls as well as a lower bill. When the goal is cost subject to quality, these gates are the search's objective, and they are written into the plan sign-off.